Thirty-two characters is the minimum length for the bearer token that guards a Claude Managed Agents MCP server reached from claude.ai. With no token, or a shorter one, the Streamable HTTP server will not start. A suitable value comes from this command:

```bash
openssl rand -hex 32
```

The result is stored in the variable `MANAGED_AGENTS_MCP_TOKEN`. The rule applies to the HTTP transport of the TypeScript MCP server quickstart, `mcp-server-typescript`, in Anthropic's claude-quickstarts repository.